**How a message knows which uploaded file you mean**

A Messages API request from Ruby points at a stored file by identifier. That identifier is placed under the `file_id` key of a `file` source:

```ruby
{ type: "file", file_id: file.id }
```

Here `file` is the return value of an earlier `client.files.upload` call to the Claude Files API, so keep that return value after uploading. In the Anthropic Ruby SDK (version 1.64.0 or later, which calls the Files API without a beta header), the value to read from the returned object is its `id`.